**Putting together a pre-launch checklist for Claude Managed Agents sessions. Which settings am I stuck with once the session exists?**

Four items belong on that list:

- `async_tools`, which lets the agent work while tool calls run, is create-only.
- `vault_ids`, the vaults holding credentials and secrets, is create-only, and an update request that sets it is rejected.
- Memory stores can be attached only through the `resources` array of the create call; `resources.add()` cannot attach them.
- `budget`, the hard spending cap, can never be added afterward. If it was set at creation, it can be changed or removed.

Other things stay adjustable. An update can change `title` and `metadata`, and it can override the session-local `agent.tools` and `agent.mcp_servers`. Missing one of the four above means creating a new session.